Diagnosing what is wrong comes before choosing a fix for an underperforming Claude ticket router. If the trouble is 20+ intent categories, a taxonomic hierarchy of classifiers fits. If tickets vary enormously, retrieving relevant examples by similarity search in a vector database fits. If foreseeable cases such as implicit requests get misclassified, explicit instructions or examples fit. These three are the additional performance strategies intended for complex scenarios, past what guardrails and standard prompt engineering provide.